A freelance translator who uses Claude every day came across an article describing trends in how people work with AI, and she wondered how Anthropic could know such things without exposing what she types. The system behind this kind of knowledge is Clio, which Anthropic built for aggregated, privacy-preserving analysis of data. "Aggregated" means the analysis looks at many uses together rather than at one person. Clio lets Anthropic understand important trends and behaviors in how its products are used, without compromising individual privacy or customer confidentiality. That description covers Clio as used for research and aggregate usage analysis. Anthropic also runs a different, safety-focused version of Clio, whose results can be linked back to individual accounts and which only a small number of authorized staff can view.